**Tags are per organization, so tag reports are too**

Because tags belong to a single organization, no single request can break down usage or cost by tag across several child organizations. In Claude Platform's beta Usage and Cost Analytics API (`analytics-usage-cost-2026-08-24`), the key that normally spans child organizations is the parent organization's key, and it receives `400` as soon as a tag appears in the grouping or the filter. That holds for project tags and equally for chat and session tags, which use `claude_apps`. A finance script that needs tag totals runs one request per child organization, authenticating each with that child's own Analytics API key.